# Troubleshooting Claude Tag API errors

This entry covers failed requests to the Claude Tag API, the beta interface that organizations on a Claude Enterprise plan use to manage Claude in Slack channels. Begin with `error.details.error_code` in the response. Some errors put a code there and others don't. These are the common cases.

**`404` and no code.** One of the IDs may be wrong, or the `anthropic-beta` header may be missing or mistyped; the expected value is `experimental-claude-tag-2026-10-21`. If the failing call was a channel setup, verify two more things: that Claude's Slack app is installed, and that it can see the channel. A private channel needs Claude added in Slack before you set it up.

**`api_key_scope_missing`.** The key doesn't have the permission that this request calls for. Reading with `GET` takes the `read:claude_tag` scope. Writing with `POST` or `DELETE` takes `write:claude_tag`. Switch to a key with the right scope; only the primary owner can create one.

**Any code beginning with `slack_channel_set_up_`.** The request half succeeded. The channel now exists in Claude Tag, but the settings in your request weren't stored. Fix those settings and resend.

**`slack_channel_enabled`.** You tried to remove a channel before turning Claude off in it. Send `{"settings": {"enabled": false}}` to `POST /slack_channels/{id}`, then repeat `DELETE /slack_channels/{id}`. Be certain before you retry, because removal can't be undone.

**`compliance_configuration_restricted`.** The change isn't one that your organization is able to make. Using zero data retention is one example of a reason.